**Old progress updates look disposable, but the job isn't done**

After five progress reports on a long build, the first four may seem worth deleting to shorten a request. Leave them in place while the build is unfinished. The Claude Messages API learns the state of a call from the conversation alone, and an unfinished call stays in `messages` along with all the `tool_result` blocks sent for it so far. This retention rule is part of async tools, the feature in which a result with `status: "running"` holds a call open for later results.